**Too many findings for one reader**

The head of corporate development at a software company is leading a purchase. Counsel has logged a long list of issues from the seller's contracts, and she has fifteen minutes between calls. She asks the lawyer for something she can actually use.

Anthropic's deal-team-summary skill, part of the corporate-legal plugin in the anthropics/claude-for-legal repository, is built around this reader. Its purpose statement says: "The deal lead doesn't read 200 findings." What a deal lead does read, according to the skill, comes down to three things: what's material, what changed since the last brief, and what needs a decision. The skill compresses the diligence output to the right level for whoever is reading. The exec brief reflects those three interests directly, with sections titled "Material findings", "Decisions needed" and "Since last brief".